**Can I redeem a fallback credit token from another workspace, or use it twice?**

We run retries through a separate workspace. Also wondering whether resending the token earns the refund again.

**Answer:** The separate workspace won't work. In the beta Messages API, `fallback_credit_token` is the opaque code from a refusal's `stop_details` that refunds the cache-miss cost of retrying on the fallback model. The retry must come from the same workspace and the same platform as the refused request, and a mismatch in either returns a 400. That holds for both retry forms, whether you resend the same body or append an `assistant` message with the partial content. As for reuse, resending a token for a prefix that is already warm is permitted, but it yields no additional credit.